**Q: I'm new to this and got as far as the second TODO in the Research Desk workshop. I think it's the piece that streams the reply back, somewhere under the API routes. Have I got that right?**

You have. In the Research Desk workshop, part of Anthropic's GitHub repository anthropics/cwc-workshops, TODO 2 is in `src/app/api/desk/stream/route.ts`. That file is the SSE (server-sent events) event-stream proxy. The workshop leaves the chat round-trip, meaning sending a message and streaming the reply, among its numbered `TODO(workshop-N)` stubs. The sending side, the `user.message` send, lives in a different file, `src/lib/orchestrator.ts`. A finished `src/app/api/desk/stream/route.ts` is kept at the same path inside the `research-desk/solutions` folder if you want to compare.